**What does the SDK actually do between Claude and my browser?**

*If I use the browser toolset in the Anthropic Python SDK, do I still have to assemble tool results myself?*

No, the SDK builds them. With the browser and computer toolsets (beta, in the Python and TypeScript SDKs), the SDK is the link between Claude and your browser or desktop. For each call it does three jobs:

1. It runs whatever checks you have configured, such as an approval callback.
2. It forwards the call to your driver if the call passes. The driver is the component you supply that operates the browser or desktop.
3. It takes what the driver returns and builds the `tool_result` from it.

So the driver performs the action and returns the outcome, and the SDK turns that outcome into the tool result.